# Default prompt cache TTL for API key, cloud provider, and usage credit billing in Claude Code

An API key, a cloud provider, and usage credits spent past a plan's limit all give Claude Code the same default prompt cache TTL (time to live, the idle gap a cached prefix survives): five minutes. That value covers both request buckets. The main conversation, meaning interactive turns, `-p` runs, and Agent SDK turns, gets five minutes, and so does everything else, such as subagents, workflows, and compaction. The default changes only if you choose a TTL yourself.